**Review comments on a Claude spend summary script**

The pull request adds this Python script, which calls the cost endpoint of the beta Usage and Cost Analytics API:

```python
import anthropic

client = anthropic.Anthropic()

rows = client.beta.organization.analytics.cost.list(
    starting_at="2026-09-01T00:00:00Z",
    ending_at="2026-10-01T00:00:00Z",
    group_by=["model", "cost_type", "token_type"],
)

dollars, calls = 0, 0
for row in rows:
    dollars += float(row.cost.amount)
    calls += row.cost.requests
```

**The unit is wrong.** `amount` and `list_amount` are strings that express cents to six decimal places. A value of `"41280.000000"` means $412.80, so `dollars` comes out 100 times too large. Use `Decimal(row.cost.amount) / 100` from Python's `decimal` module.

**`calls` will fail.** Grouping by `cost_type` or by `token_type` makes `requests` null on all rows, so there is nothing to add. Remove the counter, or fetch request counts in a second query without those two dimensions.

**Label the total.** `amount` reflects discounts but not credits. If the reader wants undiscounted prices, sum `list_amount` instead. No conversion step is needed, since `currency` is always `"USD"`.

**Expect eight rows per model.** Five have the cost type `tokens`, one per token type (`cache_read_input_tokens` is one of them). The other three are `web_search`, `code_execution`, and `session_usage`.

**There is room for more dimensions.** `group_by[]` allows five, but `cost_type` and `token_type` are exempt from that count, so only `model` uses a slot here. They are exempt from `limit` too, so any later page-size check must tolerate pages larger than `limit`. Don't reuse this `group_by` list against the usage endpoint, because these two dimensions are available on the cost endpoint alone.